The `discovery.md` reference file of the build-connector skill, part of Anthropic's small-business plugin in the GitHub repository anthropics/knowledge-work-plugins, sets an order for finding a way to reach a business owner's tool. Claude first searches native connectors, then Zapier connections, then looks for a documented API. Step four is checking whether the tool offers a scheduled export, meaning a report or file the system sends out automatically on a timetable. The file describes this fourth option as "Underrated and often the best answer."